**Claude 101 Orientation: questions and answers**

*What is Orientation?*
Orientation is the opening lesson of Claude 101, a Claude Academy course about Claude, the AI assistant from Anthropic. Anthropic's education team presents the course.

*How long does it take?*
The lesson runs about 5 minutes. It includes a welcome video of 3 minutes.

*What should a learner be able to do afterward?*
The lesson has two aims. A learner who finishes it can explain how the course helps them do more with Claude, and can set a goal for what they want to do with Claude.

*Is the video unique to this lesson?*
No. All lessons in Claude 101 share the same two parts: a video that brings the concepts to life, and a written lesson in which the learner keeps working through the ideas.

*Is the course suitable for someone who has never used AI?*
Yes. People who have never tried AI are part of its intended audience, as are people who are just getting started and want to know how Claude can help with their work.

*Is it too basic for a regular Claude user?*
The course is also meant for people who have used Claude for a while and feel they are only scratching the surface.

*What does the full course lead to?*
By the end, learners understand what Claude is, what it can do and how to work with it, whether directly in Claude or in the tools they already use.